An administrator has picked **Organization** on the Data retention page of the Claude Console, holds a role that includes the **Encryption keys** section, and still can't see it. One explanation remains: customer-managed encryption keys (CMEK) aren't enabled for the organization. The administrator's next move is to ask the people who switch the feature on, the organization's Anthropic account team.